**I assume `sources.instructions` on the Claude Tag Slack channel data source is a single object naming the one level that wins, like `sources.model`. Right?**

No. In the Anthropic Terraform provider's `anthropic_beta_claude_tag_slack_channel` data source, `sources.instructions` is an Attributes List. No single level wins for instructions, because they add up: the text from every settings level that sets `instructions` is joined, broadest first. The list mirrors that behavior. It holds every settings level that contributes text, ordered broadest first, which is the same order in which the text is joined. When no level contributes any text, the list is empty. By contrast, `model` is decided by the nearest settings level that sets it, and `sources.model` is a single Attributes object.